**I only tidied a tool's schema and didn't touch any messages. Why would Claude Opus 5.6 treat that as editing the conversation?**

Tool definitions are part of what the API checks. Conversations on Claude Opus 5.6 need to be append-only: when you send a thinking block back, the API verifies that the `system` prompt, `tools` and messages before it haven't changed. Changing a tool's schema counts as an edit, even when the purpose is to remove nonstandard keywords that Claude Opus 5.6 rejects with strict tool use. By default, a request that fails the check returns a "bound to a different conversation" 400 error. A Message Batches item gets no error by default, and the API can drop the failing blocks instead.

Apply schema changes in new conversations if you can.